To judge a finished run of the single-agent-loop-kit support-desk exercise, a user can set it beside two real runs and a list of expected verdicts. One real run followed the runbook's prompt, and its plan, results and traces are stored in `example-run/`. The other made a single change, calling the `diagnostics` subagent as a tool, and sits in `example-run/as-tool/`. Whether Claude Code's audit reached the right verdict on each subagent is checked against `ANSWER-KEY.md`.